One run out of two was how often a regression surfaced after Anthropic folded one subagent into another, which is why Anthropic says each eval task should be run repeatedly. It also says that, ahead of every change, the eval should cover each production chain of agents and each rule the agent must not break. In that case latency dropped, yet a previously passing process failed: holding the order lookup tool, the main agent replied by itself and never asked the shipping specialist for the delivery date. The test used a sample support agent, described in "Building agents: When to fold subagents into your main agent loop."